**Q: New here. Our users type "stop" or "cancel" and my TypeScript app forwards that text to the Claude Managed Agents (beta) session as a message. Is there a better way?**

Yes. Map "stop", "nevermind" and "cancel" commands to a `user.interrupt` event:

```ts
await client.beta.sessions.events.send(sessionId, {
  events: [{ type: 'user.interrupt' }],
});
```

A normal message waits in the queue, while the interrupt goes ahead of it and halts the agent mid-task. The agent doesn't see the interrupt as a message; it simply stops. To change direction, send a follow-up `user` event that explains what to do instead. If the session is paused at its budget, the interrupt is accepted but does nothing.